A plant manager asks Claude to write up a rejected weldment and gets back a blocked report and a question. He assumes the tool broke. The ncr-writeup skill in Anthropic's Claude for Manufacturing plugin says that a nonconformance report (NCR) blocked on a missing requirement is a normal outcome and not a failed run.

In the skill's words, blocking is "the skill doing the one thing it exists to do," which is "refusing to record a nonconformance against nothing." What it hands back is a specific, answerable question instead of a document that would not survive an audit. The manager's next step is to have someone answer that question, for example by confirming whether the characteristic is uncontrolled or specified somewhere Claude could not see.